Organization settings > Capabilities holds the organization-wide memory setting for Claude Team and Enterprise plans. Owners and Primary Owners use it to turn memory, Claude's ability to remember context across chats, on or off for the whole organization, and it is on by default. While it is on, individual users manage their own memory setting, which they can check in Settings > Your Claude. Owners can't turn memory on for an individual user.